Reading open-source code and committing changes inside the sandbox both work in a Claude Managed Agents (beta) session with no GitHub credential, provided the mounted repository is public. The limit appears when those commits have to leave the sandbox, because `git push` fails in that setup. If the agent is expected to send its work back to GitHub, give the `github_repository` resource a GitHub token in its optional `authorization_token` field (`authorizationToken` in Java and PHP, `AuthorizationToken` in C# and Go).